**Q: Charts in pptx-author decks: native PowerPoint charts or pictures?**

That depends on whether fidelity matters. When it does, the pptx-author skill in Anthropic's financial-services repository prefers embedding a PNG image rendered from the model, meaning the financial model behind the deck, over a native pptx chart. The skill's wording is "prefer embedding a PNG rendered from the model over native pptx charts when fidelity matters." This is a conditional preference, and it does not forbid native charts. It is one of the conventions the skill gives Claude for decks built as files with `python-pptx` in headless managed-agent sessions.